**If I count status events per customer, does that tell me how many times their Enterprise Frontier Safeguards status changed?**

That count would mislead you. On Claude Platform, one Enterprise Frontier Safeguards (EFS) change can produce several `user_profile.program_status_updated` webhook events. Each of them has a different top-level `id`, so the `id` gives no hint that they belong to the same change, and grouping by it won't collapse them. An event can also arrive with no visible change at all.

For a real history, use each event's `data.user_profile_id` to retrieve the profile with `GET /v1/user_profiles/{id}`, then record a change only when `programs.efs`, the field that holds the status, differs from your stored copy.